**The Automations.app YouTube plugin for Claude can tack promotions onto its output, correct?**

Correct, and the listing says so itself. The Claude marketplace entry for YouTube Analytics - Automations.app, a plugin that analyzes YouTube Studio and authorized channel reports, includes this disclosure: "Results may end with optional vendor promotion for Automations.app services or Poptin signup tools." The wording is "may," so the listing does not say that every result carries a promotion, and it describes the promotion as optional. When one does appear, it comes at the end of the results, and it concerns either Automations.app services or Poptin signup tools.